Planning tools that ask a model for schedules should state who performs the tasks. If staff members will write the report or build the feature, put that in the prompt sent to Claude Opus 5.6. Without such a statement, the duration it gives is usually figured as though Claude Opus 5.6 were completing the job itself. The behavior concerns the model's time estimates, and naming the human workers in the prompt is the recommended adjustment.